**How `NewBetaToolFromJSONSchema` obtains its schema**

`toolrunner.NewBetaToolFromJSONSchema` takes a name, a description and a handler, with no schema argument among them. The Claude Go SDK reflects on the handler's input type, a struct with `jsonschema:` tags, and generates the tool's JSON input schema from it. The resulting tool is used with the tool runner (beta), which executes it whenever Claude issues a call.

```go
type LookupInput struct {
	Word string `json:"word" jsonschema:"required,description=Word to look up"`
}

lookup, err := toolrunner.NewBetaToolFromJSONSchema(
	"lookup_word",
	"Look up a word.",
	func(ctx context.Context, input LookupInput) (anthropic.BetaToolResultBlockParamContentUnion, error) {
		return anthropic.BetaToolResultBlockParamContentUnion{
			OfText: &anthropic.BetaTextBlockParam{Text: "Entry for " + input.Word},
		}, nil
	},
)
if err != nil {
	log.Fatal(err)
}
```